`Router_Query_Engine.ipynb` is a notebook in the `third_party/LlamaIndex` folder of the Claude Cookbooks (`anthropics/claude-cookbooks`). It shows how to use `RouterQueryEngine`, which is part of LlamaIndex, to route user queries to different indices. LlamaIndex is a data framework for LLM-based applications that benefit from context augmentation, and this notebook is the second of six cookbooks for building LLM applications using Anthropic and LlamaIndex.